# Manual Page: An Operator Tool for Claude Managed Agents Sessions

`agentctl` is an example in-house command-line tool. Each command wraps one Claude Managed Agents behavior, and the notes describe what the platform does.

## `agentctl stop --thread ID`

Sends `user.interrupt` with the given `session_thread_id`, which stops that one thread of a multiagent session. The flag is mandatory in this tool, because an interrupt without the field reaches every non-archived thread, including the primary.

## `agentctl answer`

Replies to a tool ask, that is, a call waiting on approval or on a result from the client. The command stays enabled when the session has a budget (a cap on consumed list cost) and one of its threads is paused at the cap. If another thread is waiting on a tool ask in that situation, the session-level `stop_reason` reads `requires_action` instead of `budget_reached`. Answer as usual; settling the ask causes no model request.

## `agentctl allowed`

Prints the events that a session at its cap still accepts, called settle events:

- `user.tool_confirmation`
- `user.tool_result`
- `user.custom_tool_result`
- `user.interrupt`

The output adds a reminder that none of the four resumes the paused session. Only a change to the budget, or its removal, does that.

## `agentctl find-stop`

Searches the history from `GET /v1/sessions/{id}/events` for an interrupt. The tool matches on `processed_at` and prints the IDs of neighboring events, since an interrupt's own ID may be empty in the current implementation.

**Known limitation:** an interrupt sent while the session was paused at its budget cap is never persisted, so `find-stop` has nothing to locate and returns no match.